The tres-asc845-swap-reprice-skill, part of the TRES Finance plugin for Claude Code, reprices the inflow legs of swap transactions under ASC 845 (Nonmonetary Transactions) so that a clearing account nets to zero. Before anything is changed, the skill has Claude preview the reprice plan. Claude presents the stdout summary of the orchestrator script, `orchestrate_reprice.py`, and/or the plan JSON as a table with one row per transaction:

```
TX Identifier | Outflow Total | Inflow Before | Inflow After | Adjustment
--- | --- | --- | --- | ---
0xabc... | $1,234.56 | $1,230.00 | $1,234.56 | +$4.56
0xdef... | $5,678.90 | $5,670.00 | $5,678.90 | +$8.90
```